An esports organisation wants a team-chat digest of which cloud sessions moved since the previous run. The current script compares two full snapshots to find the differences.

The Compliance API on Claude Platform can do the filtering for remote sessions (sessions that run in the cloud). The script sends `order_by=updated_at` with a lower bound, either `updated_at.gte` or `updated_at.gt`:

```text
GET /v1/compliance/apps/sessions/remote?order_by=updated_at&updated_at.gt={last_run_timestamp}
```

Three rules apply, and breaking any of them returns a 400 `invalid_request_error`:

- One of the two lower bounds is required.
- On the first page, the bound must be no more than 30 days ago.
- `organization_ids[]` is the only other filter allowed, so `user_ids[]` and `project_ids[]` must be left out.

The timestamp uses RFC 3339 format with an explicit UTC offset. The script passes `next_page` as `page` until it is `null`.